**Q: What's the `reach` field on a Claude plugin object?**

In the Claude Plugins API (Claude Enterprise organizations), `reach` classifies how far the served version, the one claude.ai serves to members, reaches. Its value is `remote`, `privileged`, `contained`, or `null` when the version is not classified.

A version is `remote` if it declares an MCP server or a CLI, or something that counts as one. `privileged` covers versions that are not `remote` but include things such as hooks or pre-approved tools, and `contained` applies when neither fits. If a Markdown file that could change the value was unreadable or past a size limit, the version is not marked `contained`. The value is normally worked out when a version is stored, under the rules of that time.